A shared helper in a restaurant-reservation bot adds the same settings to every Claude Haiku 5.5 request, so that edited conversations lose stale reasoning and carry on. Most calls work. The fast path for opening-hours questions, where reasoning is turned off, returns a 400 every time.

The helper sends `block_binding`, the preserved-thinking setting behind `"drop_block"` mode, in which a `thinking` block is dropped when the history before it has changed. On Claude Haiku 5.5, `block_binding` works only with `thinking: {"type": "adaptive"}`. The fast path uses `thinking: {"type": "disabled"}`, which Claude Haiku 5.5 accepts at effort `high` or below, and sending that together with `block_binding` is a 400.

No `drop_block` mode exists while thinking is disabled. The helper should omit `block_binding` on those calls, or the fast path should switch to adaptive thinking.